**Comparing the Seamless plugin's tools by verb**

The tools listed for Seamless, the Seamless.ai plugin in the Claude marketplace, have names that begin with a verb followed by the thing they refer to. Sorting them by that opening verb shows which objects have which operations listed.

| Verb | Listed tools |
|---|---|
| create | `create_campaign`, `create_campaign_step`, `create_email_draft`, `create_list`, `create_saved_search`, `create_task`, `create_template` |
| delete | `delete_campaign`, `delete_campaign_step`, `delete_list`, `delete_saved_search`, `delete_task`, `delete_template` |
| execute | `execute_campaign_action`, `execute_campaign_step_action`, `execute_task_action` |
| get | `get_activity_feed`, `get_campaign_metrics`, `get_credits`, `get_email_draft`, `get_lists`, `get_my_companies` |
| add | `add_contacts_to_campaign` |
| clone | `clone_campaign` |

Six objects have a matching create and delete pair: campaigns, campaign steps, lists, saved searches, tasks and templates. For email drafts, the listed pair is `create_email_draft` and `get_email_draft`.

The execute names all end in "action" and apply to three objects, which are campaigns, campaign steps and tasks. Those three objects each appear under create, delete and execute.

Among the get tools, three relate to objects that also have a create tool: `get_campaign_metrics` to campaigns, `get_email_draft` to email drafts and `get_lists` to lists. The other three names in that row, `get_activity_feed`, `get_credits` and `get_my_companies`, refer to an activity feed, credits and companies.

The add and clone verbs each appear in a campaign tool, `add_contacts_to_campaign` and `clone_campaign`. Campaigns appear in every row of the table, which makes them the object with the widest range of verbs among these Seamless tools.